**Design note: Claude Platform user profiles for a model gateway**

*Context.* We operate a gateway that passes requests from outside companies to the Claude API. All of those requests reach Anthropic under our organization. A user profile lets Anthropic tell one of these end customers apart from us and from the others. Being a gateway does not put us outside the feature's audience: it covers gateways, routers and resellers along with any other business that offers Claude to people outside the company. Our own usage needs no user profiles.

*Classify first.* We plan to offer Enterprise Frontier Safeguards to some end customers. A platform that does so, or that offers zero data retention on certain models, should classify each offering before anything else, since the classification determines how many user profiles are needed. Profile creation for these offerings therefore waits on that step.

*Program approvals.* Some end customers use the Cyber Verification Program through us, which makes user profiles mandatory for them. An approval for an Anthropic program of this kind is held by the end customer. Our gateway does not own it, and our data model should not record it as ours.

*Billing.* Adding user profiles does not, alone, alter pricing or billing. Should we adopt Linked billing, the user profile would take on a second job as the way we identify the customer to bill.